**How do I make risk detection act on its own and halt an agent? Any side effects? (Claude Managed Agents, self-hosted)**

The setting is called **Auto-pause**. On the **Risk detection** page, click **More actions**, turn on **Auto-pause**, and confirm.

The side effects are substantial. When an agent is paused:

- All of its running sessions stop.
- New sessions are blocked.
- The sandboxes of all its sessions end.

Resuming the agent doesn't bring those sandboxes back. To resume it, an administrator clicks **Resume** on the agent's page, and the next check can pause the agent again. Weigh the sandbox loss before you confirm.